Messages API support for Linked billing is listed as beta on the Claude API, and the listing covers all models. Linked billing is the Claude Platform OAuth feature through which a customer's Claude organization pays for the usage that it directs in your product. Models such as `claude-opus-5-6`, `claude-sonnet-4-6`, and `claude-haiku-4-5-20251001` share the same beta status. Requests that send `billing_policy` need the `user-profiles-billing-2026-10-01` header, and requests that use billable code execution can't bill a customer.